The owner of a logistics company's Claude organization notices dispatchers starting jobs in Claude Desktop that then click through websites in Chrome. She wants that paused until her staff has been trained.

This behavior comes from Claude in Chrome, the browser extension that lets Claude read, click, and navigate websites. Users who have both the extension and Claude Desktop can begin a task in the desktop app and let it handle the browser work. On Team and Enterprise plans, one way to disable this for members is to turn the extension off entirely:

1. Sign in to Claude with an Owner account.
2. Go to Organization settings > Claude in Chrome (claude.ai/admin-settings/browser-extension).
3. Toggle the extension off.

The toggle disables Claude in Chrome for the whole organization. The alternative is to disable `isLocalDevMcpEnabled` in the organization's Enterprise configuration.